**Log analysis step**

Log analysis is the step of the automated debugging workflow with Claude that collects evidence from production. It uses the AWS CLI, the command-line tool for AWS, to fetch CloudWatch logs from the last 24 hours. Because the GitHub Action that runs the workflow reads from CloudWatch, appropriate AWS permissions for CloudWatch access have to be configured when the workflow is set up.